Organizations whose users run several Claude Code sessions at once may want to control spending on fast mode, which has a higher cost per token. Requiring people to turn it on with `/fast` in every session serves that goal. On a Team or Enterprise plan, an Owner can apply the requirement organization-wide by using server-managed settings to deploy `"fastModePerSessionOptIn": true`. A key set by managed settings also limits `/fast on` to interactive terminal sessions.